When Claude creates or edits a document directly inside Claude.ai or the desktop app, the mechanism behind that ability is Skills, according to the Claude Skills Cookbook in Anthropic's anthropics/claude-cookbooks repository. A skill is a loadable package that combines instructions, code and resources. For readers who want to watch this at work in those two products, the cookbook points to Anthropic's news post titled "Claude Creates Files."